Moving from Messages API calls to Managed Agents costs no model coverage for effort on one AWS platform, where both APIs list the same 15 models for this control over token spending. They are Claude Haiku 5.5; Claude Sonnet 4.6, 5, 5.5 and 5.6; Claude Opus 4.5, 4.6, 4.7, 4.8, 5, 5.5 and 5.6; and Claude Fable 5, 5.1 and 5.2. Every Claude Mythos model is absent. The platform with this list is Claude Platform on AWS.